Creating a tag for Zoom Rooms via the Zoom API uses the granular OAuth scope `zoom_rooms:write:tag:admin`. Editing one uses `zoom_rooms:update:tag:admin`, deleting one uses `zoom_rooms:delete:tag:admin`, and listing all tags uses `zoom_rooms:read:list_tags:admin`. Only the `:admin` suffix is listed for these operations in `granular-scopes.md`, the scope reference of the Zoom plugin for Claude, which groups them under the heading Zoom Rooms Tags.